The `supplier-quote-request` skill in Claude for Manufacturing makes revision mismatch and restricted data into gates, while everything else it finds goes on a missing-items list for the user to decide. The skill's reason is that both produce harm that lands somewhere other than where the mistake was made: with a supplier who built to the wrong print, or as compliance exposure the plant carries. Neither is visible until much later. A missing lead-time requirement, by contrast, produces a worse bid that is visible immediately.